**Decision guide: changing tool runner parameters in Python versus TypeScript**

The Claude SDK tool runner (beta) repeats one cycle: send a Messages API request with the current state, yield the response to your loop body, and check afterward whether the message history was modified. An unmodified history leads to an automatic append of the assistant message and tool results, or to an exit when the message has no tool calls. A modified one causes the runner to skip the append and use your state as is. Similar method names trigger different branches in the two languages.

**You want a larger `max_tokens` for later requests in Python.** Use `set_messages_params()`. Changing request parameters this way doesn't take over the history, and the runner goes on appending the assistant message and tool result.

```python
for message in runner:
    runner.set_messages_params(lambda params: {**params, "max_tokens": 2048})
```

**You want to add messages in Python.** Use `append_messages()`, which does take over. Skip any message whose `stop_reason` isn't `"tool_use"` with `continue`, obtain `tool_response = runner.generate_tool_call_response()`, and, when the result isn't `None`, call `runner.append_messages(message, tool_response, {"role": "user", "content": "Please be concise."})`.

**You want to change parameters in TypeScript.** Read them from `runner.params` and replace them with `setMessagesParams()`. Inside the loop, this call, like `pushMessages()`, signals that you manage state: the current iteration's assistant message and tool result are discarded, and the next request carries your state.

| Call inside the loop | SDK | Automatic append that iteration |
|---|---|---|
| `set_messages_params()` changing `max_tokens` | Python | Yes |
| `append_messages()` | Python | No |
| `setMessagesParams()` | TypeScript | No |
| `pushMessages()` | TypeScript | No |